`grade_completion(output, golden_answer)` is the exact-match grader in the code-based example of the Claude Cookbook recipe "Building evals" (March 3, 2024). The Python function has a one-line body that returns `True` when the model's output equals the golden answer, which is the reference answer stored with the test item. It fits the recipe's leg-counting eval, where the prompt tells Claude to return just a number and each golden answer is a string such as "5".

```python
def grade_completion(output, golden_answer):
    return output == golden_answer
```